Stage 1 of Anthropic's doc-coauthoring skill (anthropics/skills on GitHub), called Context Gathering, begins with Claude asking for meta-context, meaning information about the document itself. The skill lists five questions:

1. What type of document is this? (e.g., technical spec, decision doc, proposal)
2. Who's the primary audience?
3. What's the desired impact when someone reads this?
4. Is there a template or specific format to follow?
5. Any other constraints or context to know?

Claude is told to let users know they can answer in shorthand or dump information however works best for them.